**Finding when a version of a Bedrock agent was written**

An agent in Claude Managed Agents on Amazon Bedrock (beta) has versions, numbered from 1, and the returned agent object says at what time the version in hand was written. That timestamp is a date-time string such as `2026-03-15T10:00:00Z`. The time of the very first version lives in `created_at`, so it does not answer this question for later versions; the field to read is `updated_at`.